**Worked example: building authentication test-first with Claude Code**

A developer needs a user authentication system. The obvious prompt is "build a user authentication system," and Anthropic's guide on scaling agentic coding treats this kind of request as an instance of the "do everything" trap. In the guide's account, agentic tools are enthusiastic but don't always have enough context, and the massive, unbounded tasks that new users often assign produce poor results. Its solution is test-driven development (TDD), meaning tests come before implementation, because tests provide guardrails and clear success criteria. Applied to authentication, the guide's method runs as follows.

**Step 1: Define success with tests.** Before any implementation, the developer asks Claude Code to write comprehensive tests. The test cases should state exactly what success looks like across authentication flows, edge cases, error handling and security requirements.

**Step 2: Build the first small piece.** The developer splits the work into small, testable chunks and has Claude Code write just enough code to make one test pass at a time. The guide's example order begins with basic login validation.

**Step 3: Stop at the checkpoint.** Once login validation is implemented, the developer runs the tests and reviews the code changes. Claude Code can help analyze the test results and identify issues, but the guide warns against letting it move forward until the current functionality is solid.

**Step 4: Add password hashing.** This is the second chunk in the guide's example. It is implemented the same way and followed by the same checkpoint of running tests and reviewing changes.

**Step 5: Add session management.** The third chunk comes only after password hashing has passed its own checkpoint, and it ends with another test run and review.